**My nightly 2 AM agent job on Claude Managed Agents didn't run on the night the clocks went forward. What happened, and can it happen again?**

That local time didn't exist that night, so the run was skipped. Scheduled deployments (beta header `managed-agents-2026-04-01`), which fire agent sessions from a cron `expression` and an IANA `timezone`, match literal wall-clock time. This has two daylight saving effects. On a spring-forward day, a nonexistent time such as 2AM is skipped. On a fall-back day, a time that occurs twice fires twice, so a job can run in duplicate.

If a missed or doubled execution is unacceptable, you have two fixes: move the schedule outside the 1-3AM local window, or schedule the deployment in UTC.